The `cma-dispatcher` Deployment runs the dispatcher that manages sandboxes for self-hosted Claude Managed Agents on Kubernetes. When an upgrade from 0.16.0 or earlier involves a new proxy or address, restart the stopped dispatcher only after a session read through that route returns `200`. First add any dispatcher settings to both releases' sandbox values files, apply them with the running release's chart, and resolve any `.spec.replicas` conflict. Then run this for each environment, changing only the namespace:

```bash
kubectl -n cma scale deployment cma-dispatcher --replicas=1
```

Finally, start your own workers and clients again.